**Comparison: three connector categories in Enterprise Search**

The Enterprise Search plugin in the anthropics/knowledge-work-plugins repository organizes the tools it connects to into seven categories, each written in plugin files as a placeholder. They are chat (`~~chat`), email (`~~email`), cloud storage (`~~cloud storage`), knowledge base (`~~knowledge base`), project tracker (`~~project tracker`), CRM (`~~CRM`) and office suite (`~~office suite`). The categories differ in how many MCP servers come included. Chat, project tracker and CRM show the range, with one, two and none.

| Category | Placeholder | Included servers | Other options |
|---|---|---|---|
| Chat | `~~chat` | Slack | Microsoft Teams, Discord |
| Project tracker | `~~project tracker` | Atlassian (Jira/Confluence), Asana | Linear, monday.com |
| CRM | `~~CRM` | *(not pre-configured)* | Salesforce, HubSpot |

Chat has a single included server, which is Slack. Microsoft Teams and Discord are named as alternatives. The plugin's README says that the chat source finds messages, threads, channels and DMs.

The project tracker category comes with two included servers. One is Atlassian, listed with Jira and Confluence, and the other is Asana. Teams that track their work in Linear or monday.com will find those products among the other options.

CRM is the exception among all seven categories, being the only one without a pre-configured server. Salesforce and HubSpot are both listed as options for it, but neither is included.